If access to a Claude deployment on Microsoft Foundry should follow Azure RBAC roles and your company's identity system, an API key is not the method to choose. Requests should instead carry an access token in the `Authorization: Bearer {TOKEN}` header. Before obtaining and sending that token, turn the method on for the Foundry resource itself. The method is Microsoft Entra ID authentication.